Reading a Managed Agents thread's events through the Claude API takes two identifiers: one for the session and one for the thread inside it. Both go into the URL path as strings, as in `/v1/sessions/$SESSION_ID/threads/$THREAD_ID/events`. On the beta List Session Thread Events endpoint, these path parameters are called `session_id` and `thread_id`, and the session comes first in the path.